To list roles or groups, read organizations or effective settings, or call the Security posture endpoint of the Claude Compliance API, create a Compliance Access Key with `read:compliance_org_data` selected. One key type is ruled out for this organization metadata because it can't hold that scope: the Console Admin API key, prefixed `sk-ant-admin01-...` and created on the Admin keys page at `platform.claude.com/keys/admin-keys` in the Claude Console.